# Worked example: moving a Mythos Preview application off the Claude API

A developer runs background compaction with Claude Mythos Preview on the Claude API and wants to know which other platforms could carry the feature. Background compaction is a Messages API beta, enabled by `compact-2026-09-04`, that produces a conversation summary while new turns keep arriving.

**Step 1: the starting list.** The Claude API supports Claude Fable 5.2, Mythos 5.2, Fable 5.1, Mythos 5.1, Fable 5, Mythos 5, Mythos Preview, Opus 5.6, Opus 5.5, Opus 5, Opus 4.8, Opus 4.7, Opus 4.6, Sonnet 5.6, Sonnet 5.5, Sonnet 5, Sonnet 4.6, and Haiku 5.5. Mythos Preview appears on this platform alone, so any move requires a different model.

**Step 2: subtract for each destination.**

- Claude Models on Google Cloud (Google managed) and Microsoft Foundry (hosted on Anthropic) share one list: every model above except Mythos Preview.
- Amazon Bedrock (bedrock-runtime) has every model above except Mythos Preview and Mythos 5.
- Claude Platform on AWS has every Fable, Opus, Sonnet, and Haiku model above and none of the Mythos models.
- Amazon Bedrock keeps Fable 5.1 and 5, Mythos 5.1 and 5, Opus 5.5, 5, 4.8, and 4.7, Sonnet 5.5 and 5, and Haiku 5.5.

**Step 3: pick a replacement.** Among these destinations, Claude Mythos 5.2 is listed on Google Cloud, Anthropic-hosted Foundry, and bedrock-runtime. Claude Mythos 5.1 is listed on those three and on Amazon Bedrock. A move to Claude Platform on AWS means leaving the Mythos family, for example for Claude Fable 5.2 or Claude Opus 5.6.